With an agent already created, an environment chosen and opening instructions written, a developer using Claude Managed Agents holds everything that one interaction references. The agent is identified by its ID, the environment supplies the configuration for container provisioning, and the instructions get the work going. The interaction is stateful and emits a stream of events. Its name is the Session, and its endpoint is `/v1/sessions`.